**Q: I came across a Zoom plugin in Anthropic's knowledge-work-plugins repo. What does it say the Zoom Video SDK for Web is for?**

The Zoom plugin is a partner-built Claude plugin in the GitHub repository anthropics/knowledge-work-plugins, and among its references is one on the Video SDK for Web. According to that reference, the Zoom Video SDK for Web lets you build fully customized video applications that run in the browser on top of Zoom's infrastructure. Zoom carries the video, while you, the developer, decide on the UI, the branding and the overall user experience.